# Worked example: a shell-script CLI that recommends its Claude Code plugin

`example-cli` is a tool written as a shell script, and its plugin is listed in `claude-plugins-official`. The maintainer wants Claude Code to offer the plugin when Claude runs the tool, so the script prints a `<claude-code-hint />` tag, the one-line marker that Claude Code turns into an install prompt:

```shell
if [ -n "$CLAUDECODE" ]; then
  printf '%s\n' '<claude-code-hint v="1" type="plugin" value="example-cli@claude-plugins-official" />' >&2
fi
```

For another tool, `example-cli` becomes that plugin's official-marketplace name. The `>&2` sends the tag to stderr, and the `\n` ends the line. Nothing else goes into that `printf`, because the tag has to stand alone on its line. Placed in the middle of other text, it would be ignored by Claude Code.

The maintainer then verifies the behavior from an ordinary terminal. Running `CLAUDECODE=1 example-cli` should put the tag on stderr. Running plain `example-cli`, with the variable unset, should add nothing to the usual output.

Later a user reports seeing the raw tag after typing the command in an IDE extension's integrated terminal, where `CLAUDECODE` is also set. If the maintainer can require Claude Code v2.1.172 or later, the condition can move to `CLAUDE_CODE_CHILD_SESSION`. Those versions set it to `1` in Bash tool, PowerShell tool and hook commands, and it exists only in subprocesses that Claude Code starts:

```shell
if [ -n "$CLAUDE_CODE_CHILD_SESSION" ]; then
  printf '%s\n' '<claude-code-hint v="1" type="plugin" value="example-cli@claude-plugins-official" />' >&2
fi
```